**Headers for Get Compliance Role?**

The Claude API's Get Compliance Role endpoint (`GET /v1/compliance/organizations/{org_uuid}/roles/{role_id}`) lists two header parameters, both strings. The first is `anthropic-version`, for example `2026-10-21`. The second is `x-api-key`, which is marked optional; `anthropic-version` carries no optional marking. A request that leaves out `x-api-key` can send a compliance API key in an `Authorization` header as a bearer token:

```bash
curl https://api.anthropic.com/v1/compliance/organizations/$ORG_UUID/roles/$ROLE_ID \
    -H 'anthropic-version: 2026-10-21' \
    -H "Authorization: Bearer $ANTHROPIC_COMPLIANCE_API_KEY"
```